Claude Desktop on AWS, Google Cloud, or Microsoft Foundry is deployed like any app an organization already manages, according to Anthropic's June 22, 2026 announcement. Admins export policy templates from the setup UI and push them through Intune, GPO (Group Policy), or Jamf. An offline installer covers air-gapped environments, meaning those isolated from outside networks.